To verify a rollout, a QA tester at a parking app swaps one Slack add-on for another, then checks in a conversation with Claude that was already under way. The new add-on is absent, and she files a bug.

What she saw is expected. The swap went through Update Bundle Plugins in the Claude Tag API (beta, Claude Enterprise organizations only), which edits the plugin list of a Bundle: instructions and access attached to Slack channels or workspaces. The new list applies to sessions that begin after the update. A session already running doesn't gain the added plugin, and it might hold on to the removed one.

Her test should therefore use a session started after the update. The release notes for staff should also avoid promising that the old plugin disappears at once from work in progress.